**A teammate says `ANTHROPIC_BASE_URL` is just a config value and we can repoint our dispatcher during business hours with no downtime. We run self-hosted Claude Managed Agents on Kubernetes. Is he right?**

He's not, and the risk is lost data. The dispatcher is the component that manages sandboxes in a Kubernetes deployment of self-hosted Claude Managed Agents. If its `ANTHROPIC_BASE_URL` changes while it's running, it can delete sessions' files. Changing its proxy while it runs carries the same danger.

Schedule a window instead. Stop the dispatcher and its sandboxes first by following the "Stop running work" procedure through step 3; your servers stay up during this. Make the address or proxy change only after the dispatcher is down, and confirm that reading a session through the new route returns `200` before you continue.